What `auto` regards as your instruction matters when you use this permission policy in Claude Managed Agents (beta). While evaluating tool calls, the server treats the text of `user.message` events and the description in a `user.define_outcome` event as coming from you, including end-user text that you relay. It can also read earlier tool results, whose text can sway how a later call is judged. Where such text should not be enough to run a tool, set `always_ask` on that tool.